When Claude apps gateway sessions fail to renew because the identity provider returns no id_token on refresh, a longer `session.ttl_hours` is only a stopgap and comes with a tradeoff for deprovisioning. PingFederate is fixed in its own settings: turn on **Return ID Token On Refresh Grant** under **Applications > OAuth > OpenID Connect Policy Management**. Okta and similar providers return the id_token only if the refresh request asks for `openid` again. The gateway key that adds that request, from v2.1.260 and with no effect on PingFederate, is `oidc.scope_on_refresh: true`.